Tomás, who writes tooling for an accounting firm, wants to attach a spreadsheet to an agent conversation. Out of habit he types `client.beta.sessions.resources.create(...)` and cannot find any such method.

In the Anthropic TypeScript SDK, something attached to a beta Managed Agents session is called a resource, and the method that attaches one is named `add`, not `create`. It takes the session's ID first, sends POST /v1/sessions/{session_id}/resources, and returns `BetaManagedAgentsFileResource`. To see what the session has attached, Tomás calls `list`, which sends GET to that same path and returns `BetaManagedAgentsSessionResourcesPageCursor`.

```ts
client.beta.sessions.resources.add(sessionID, { ...params });
// POST /v1/sessions/{session_id}/resources -> BetaManagedAgentsFileResource

client.beta.sessions.resources.list(sessionID, { ...params });
// GET /v1/sessions/{session_id}/resources
// -> BetaManagedAgentsSessionResourcesPageCursor
```

Both `add` and `list` expect `sessionID` as the first argument.